At 6:00 AM a review of agent sessions began at a ferry operator, and ten minutes later the server crashed. It is back up, yet the review still hasn't ended and no new one will start. Kwame has switched the feature off and on twice.

The feature is risk detection on a self-hosted Managed Agents server, and switching it off and on doesn't clear a stuck check. A check that a server crash interrupts blocks new checks, then clears 20 hours after it started. The clock runs from the start time, so this one clears at 2:00 AM the next day.

Waiting is the remedy. In the meantime the server log can show `waits for an open run`, which fits this state.